**Placeholder names in the `RULES` table**

The `RULES` table of the Claude in Office Python bootstrap reference server, in Anthropic's anthropics/financial-services repository, ships with placeholder group and user names. These should be replaced with your real Entra Object IDs, which are GUIDs. The table is also held in memory, and the README advises swapping it for your real source of truth, giving a database or a config service as examples.